**Q: Can a Claude Code subagent keep its own notes for a project, or does it share memory with my main session?**

It can keep its own. Add this to the subagent's frontmatter:

```yaml
memory: project
```

While auto memory is on, a subagent with that setting gets a dedicated memory directory under `.claude/agent-memory/`. Auto memory is the feature through which Claude saves notes across sessions. The subagent reads and writes its own file at `.claude/agent-memory/<agent-name>/MEMORY.md`. That file is separate from your main session's auto memory, which lives in `~/.claude/projects/`. Both conditions matter: the frontmatter needs `memory: project`, and auto memory must be on.